Server state goes to React Query and complex state to React Context plus `useReducer` in the frontend that Anthropic's archived re:Invent 2025 coding agent demo specifies for its sample project management app. Client-side navigation is assigned to React Router v7, utility-first styling to Tailwind CSS v4 (loaded with the `@tailwindcss/vite` plugin), the dev server and static builds to Vite 6, and the components to React 18. This set of choices is listed in `prompts/canopy/BUILD_PLAN.md`, the build plan for Canopy.